# What Zoom Realtime Media Streams Is

Zoom Realtime Media Streams, abbreviated RTMS, gives an application real-time access to what is happening in a live Zoom session. The `zoom-rtms` reference skill in the partner-built Zoom plugin for Claude describes five kinds of data that RTMS carries: audio, video, transcript, chat and screen share. They can come from four products: Zoom meetings, webinars, Video SDK sessions and Zoom Contact Center Voice.

## No bot in the room

One way to capture a meeting is to have an automated client, a participant bot, join it. RTMS does not require this. It uses a WebSocket-based protocol with open standards, and the application collects media data directly from Zoom's infrastructure. The skill calls RTMS a data pipeline for that reason.

## A backend service

Under a heading marked critical, the skill states that RTMS is primarily a "backend media ingestion service." The developer's own backend is the component that receives the live audio, video, screen share, chat and transcript data and processes it. RTMS by itself is not a frontend UI SDK, so a developer who adopts it gets media to work with and not an interface for users.

## Started by events

Processing in RTMS is event-triggered. A webhook is a notification that one service sends to another's endpoint when something happens, and RTMS relies on one to begin. The backend waits until an RTMS start webhook event arrives, and stream handling begins only after that. The order of work is therefore the start event first, followed by the handling of media that arrives over WebSocket.